**One slow call among several**

Claude's response asks for three things, and one of them, a call to your custom test tool, will take minutes. On a model that supports the Claude API's async tools, you can reply to all three in a single message: ordinary results for the quick calls, and for the slow one a first result that says the work has begun.

```json
{
  "type": "tool_result",
  "tool_use_id": "toolu_01",
  "content": "Started job 12. The tests are still running.",
  "status": "running"
}
```

This block is a running result, and it turns the call async. It works only for a call to a custom tool.